**Q: First day with Claude Platform on AWS and I can't find it anywhere in the Bedrock Console. Where's the web UI?**

You're looking in the wrong console. Claude Platform on AWS uses the Claude Console, which lives at `platform.claude.com`, and you reach it through the AWS Console.

The Bedrock Console belongs to Claude in Amazon Bedrock, where it serves both offerings, `bedrock-mantle` and `bedrock-runtime`. The split follows who runs each product: Anthropic operates Claude Platform on AWS, and AWS operates Amazon Bedrock. For Claude Platform on AWS, expect to manage things in two places, the Claude Console and the AWS Console.